You asked Claude to prompt you at 3 PM, quit the app at noon, and heard nothing until you launched it the next morning. That is the expected behavior in Claude Desktop when your organization deploys it with its own model provider. Delivery happens only while the app is running, and anything that fell due during the closure comes once you reopen it. This rule covers reminders in Cowork tasks that live on your computer.